Reading one franchise inspection report is easy for the agent that a coffee chain's developer built. Now operations wants a single summary drawn from several hundred reports, plus supplier notices and customer review sites. The developer's workaround is a loop that starts one session per report and glues the answers together afterward.

Work of this breadth, hundreds of documents or many sources, is what dynamic workflows in Claude Managed Agents are for. The agent itself runs many agents in phases as a background job called a workflow run, which takes over from the hand-written fan-out loop.

The agent's configuration gets this setting:

```
multiagent: {type: "multiagent_20261001", workflows: {type: "enabled"}}
```

Its system prompt gets a line that says when to start a run, such as for any request covering the full set of reports. The feature is on for every team.